**Q: Before drafting findings I want two views: where the stories clash, and what the best evidence is. Can the claude-for-legal investigation skill give me both?**

The internal-investigation skill in Anthropic's employment-legal plugin defines a query type for each. A conflict query ("where do accounts conflict") surfaces all `contradicts_entry` links, the log field that points from one entry to another it contradicts. For every conflict, Claude is told to state what the conflict is, which entries are in tension, and what documentary evidence, if any, bears on it. A strength query ("what's the strongest evidence on each issue") is answered issue by issue, identifying the highest-significance log entries, any documentary corroboration, and any unresolved conflicts.